A night-shift foreman at a quarry worries that a serious near miss at 2 a.m. would sit unnoticed until someone arrives with coffee, while a flood of minor alerts would wake people for nothing. Presien's /loop platform, which uses Claude to reason over detections from computer vision on heavy machinery, sorts events by urgency. According to Anthropic's case study of Presien, /loop runs continuously, 24 hours a day, reviewing events as they happen. Critical detections trigger immediate attention, and other detections are queued for morning review. By the time the safety manager starts the day, the analysis is ready.